The Compliance API is an interface that Anthropic introduced on August 20, 2025 for Enterprise organizations using Claude. It gives them real-time programmatic access to Claude usage data and customer content. Anthropic presented it as a way to get better observability, auditing and governance, and as a replacement for manual exports and periodic reviews.